**Triggering a Claude Code routine with a trusted organization's token**

*We set up trust with another Claude organization. Now I want sandbox code to trigger a Claude Code routine using their access token. Does the trust cover that?*

No, that is the exception. Claude Managed Agents (beta, header `managed-agents-2026-04-01`) restricts some Claude API calls from cloud sandboxes with `limited` networking, and certain calls fail when their credential belongs to "another organization", one other than the organization that runs the session. Access tokens and API keys from your trusted organizations normally aren't classed that way. When a call triggers a Claude Code routine, though, the exemption doesn't hold, and the trusted organization's token counts as another organization's. If the restrictions reject that call, move it out of the sandbox.